A cleanup script at an airline on Claude Enterprise should flag every employee whose Claude cap was set by hand, so that forgotten exceptions get reviewed. The draft sorts rows into four buckets and raises an exception on anything else.

The sorting key is right there in the Spend Limits API. Each member's row from `GET /v1/organizations/spend_limits/effective` has a `source` field naming the level the limit resolved from:

- `user`: a per-user override
- `seat_tier`: the member's seat tier
- `rbac_group`: the member's group
- `organization`: the organization-wide default

Hand-set caps are the rows marked `user`.

The exception on unfamiliar values should go. Scope types are an open set, meaning values beyond these four can appear, and code should fall through on an unknown one rather than fail. A default branch that skips the row keeps the script running through the remaining members.